A franchise-management platform sets up each new coffee-shop location through an automated Ruby onboarding job, and every location is meant to get its own AI assistant without a person editing anything by hand.

For Claude Managed Agents, the usual recommendation is to define agents and environments as version-controlled files and sync them with `ant apply`. Creating them in Ruby code, with `client.beta.agents.create` and `client.beta.environments.create`, is for cases where they must be provisioned programmatically. The onboarding job is such a case.

The job creates the location's agent and environment once and saves both IDs. Later requests pass the saved IDs to `client.beta.sessions.create`. Agents are persistent, so the create call stays in the onboarding step and never moves into the request path. If the platform had one fixed assistant for all locations, files and `ant apply` would be the recommended route.